`MeetingChatEventListener` is the class written in step 1 of the Windows Meeting SDK chat example in the Zoom plugin for Claude. It is a chat event listener that inherits from `ZOOMSDK::IMeetingChatCtrlEvent` and overrides eight callbacks: `onChatMsgNotification`, `onChatStatusChangedNotification`, `onChatMsgDeleteNotification`, `onChatMessageEditNotification`, `onShareMeetingChatStatusChanged`, `onFileSendStart`, `onFileReceived` and `onFileTransferProgress`.

```cpp
class MeetingChatEventListener : public ZOOMSDK::IMeetingChatCtrlEvent {
public:
    MeetingChatEventListener() = default;
    virtual ~MeetingChatEventListener() = default;
    // callback overrides follow
};
```